After extracting `cli_project.zip` and navigating to the project directory in a terminal, a learner in Claude Academy's course "Building with the Claude API" sees the files of a Python chatbot that pairs a Model Context Protocol (MCP) client with an MCP server. The file passed to `python` or `uv run` to launch the chat is `main.py`. Next to it, the main project files also include these two:

```
mcp_client.py
mcp_server.py
```